**Q: `GetAccountPrograms` looks unrelated to storage. Can I drop it, and `UpdateComplianceSettings` too, from our Enterprise Frontier Safeguards setup policy?**

Keep both. A custom IAM policy for setting up Enterprise Frontier Safeguards (EFS, in beta) on Claude Platform on AWS allows these two `aws-external-anthropic` actions on `Resource: "*"`, alongside the storage ones.

`GetAccountPrograms` lets the principal see what Anthropic has approved for your organization. `UpdateComplianceSettings` lets it change the Compliance API setting. That setting affects EFS directly: turning on EFS also turns on Access Transparency for the workspace unless it's already on, and if the Compliance API is off, Access Transparency can't turn on and Anthropic refuses the save. Requests sent while the Compliance API is off might also have no Transcript.